**Handling information that may be missing (Claude Agent SDK structured outputs)**

A document might give a person's name without an email address. If a Claude Agent SDK agent is extracting contact info as validated JSON, a schema demanding both values asks for something the task may not have. To reduce structured output errors, match the schema to the task and make uncertain fields optional. In JSON Schema terms, define the property but omit it from `required`, as this Python schema does with `email`:

```python
contact_schema = {
    "type": "object",
    "properties": {
        "name": {"type": "string"},
        "email": {"type": "string"},
    },
    "required": ["name"],
}
```